**Q: We just swapped the storage bucket for our EFS project on Google Cloud. Can I delete the old one now?**

Not yet. If you are a platform offering Enterprise Frontier Safeguards (EFS, in beta, which Google Cloud calls Preview) to your own customers on Claude Models on Google Cloud (Google managed), you must keep a replaced bucket working until it expires. EFS stores retained prompts and responses in a Cloud Storage bucket in your project, and Anthropic still needs the old bucket for the data already stored there.

The same rule covers encryption keys. After you replace a key, leave the old key working until it expires too. Saving a new key or bucket does not end Anthropic's need for the previous one.